**Prompt rules for clean triples**

Three rules shape the entities and relations that Claude is asked to return from a document. Incidental mentions are skipped so that only entities central to the text remain. Predicates stay short verb phrases, for example "commanded", "launched from" or "part of". Both ends of every relation must be entities that were extracted. With the input wrapped as `<document>{text}</document>`, these rules appear in `EXTRACTION_PROMPT`, the extraction template of the Claude Cookbook guide "Knowledge graph construction with Claude".